**Slow client responses use up a run's time**

If your application is slow to respond while a Claude Managed Agents (beta) workflow run waits on it, that waiting is charged against the time the run is allowed to exist. Pausing gives no relief either, because the clock keeps moving while the run (one execution of an agent-written workflow program) is idle, and a long enough pause can finish it with `timeout_error`. The clock in question is the run's lifetime limit, settable by the agent when it starts the run.